"No stated reference on file" is the wording that appears beside a concentration, risk or drift number when there is nothing to measure it against; labels such as "typical" or "high" are not used in its place. When a reference does exist, it is stated a single time in the Data Note's form, and the rest of the review repeats it. Both conventions come from portfolio-rebalance-review, a skill in the Claude for Financial Advisors plugin by Anthropic.